`revision_mismatch` is a value of the `routing_mismatch` column in the claude-for-manufacturing plugin's consolidated dataset. A routing marked this way is not a basis for the revision being quoted: it may be shown as superseded but is never priced from. The contract's example is a revision 1 routing for PN-4471-B quoted against revision 2. Time units are restricted too. When `run_time_unit` is `undeclared` or `time_unit_flag` is set, the value is reported in its original unit and is not used for any comparison or hours figure until the plant says what the unit is.